"What's new in Claude Code" was a session at Code w/ Claude 2026 San Francisco, the developer conference run by Anthropic. Dickson Tsai of Anthropic was the speaker. The session took place in San Francisco, USA, on May 6, 2026, in a slot that ran from 10:30AM to 11:00AM. Anthropic's listing described it as "A twenty-minute summary of what's new in Claude Code: what shipped, why we built it, and how to get started."